Google Cloud (Anthropic managed) exposes Create Agent, the Managed Agents beta endpoint, on `claude.googleapis.com`. The project and the workspace ID are both segments of the URL path, which ends in `/invoke/v1/agents`. Authentication is a bearer token printed by `gcloud auth application-default print-access-token`. In the POST below, `...` stands for the agent's JSON body.

```bash
curl https://claude.googleapis.com/v1/projects/$ANTHROPIC_GOOGLE_CLOUD_PROJECT/locations/global/workspaces/$ANTHROPIC_GOOGLE_CLOUD_WORKSPACE_ID/invoke/v1/agents \
    -H 'Content-Type: application/json' \
    -H 'anthropic-version: 2026-10-21' \
    -H 'anthropic-beta: managed-agents-2026-04-01' \
    -H "Authorization: Bearer $(gcloud auth application-default print-access-token)" \
    -d '...'
```